# Questions about repeat runs when searching for a cheaper Claude model and effort

These answers apply to an eval-driven search across Claude model tiers (rows) and effort levels (columns). A cell passes when it clears a preset quality floor, and a pass makes it the incumbent, whose cost c* limits what is probed next. The noise bar is the run-to-run variation seen in baseline repeats.

**Is one passing run enough to promote a cell?**
Not near the floor. If the margin over the floor is inside the noise bar, run the cell a second time (n >= 2) before changing c*. One measured winner scored 11 of 20 on a single repeat and later 6 of 20 with nothing in the configuration changed.

**What about a narrow miss?**
Re-test it. A fail within the noise bar of the floor does not justify a step right to higher effort until it has been run again.

**Which mistake costs more?**
The false pass. It fixes c* by luck, and the real winner gets pruned. A false fail merely moves the search one cell to the right.

**Won't later probes expose a lucky pass?**
Not in time. A failure on the tier below carries no information about whether the pass above was genuine, and the final confirmation run reveals the error only once the pruned cells have been set aside.

**After a confirmed pass, do higher-effort cells on the same tier need runs?**
No. Each of them costs more than the passing cell, so none can displace it whatever it would score. The rule makes no assumption about quality, and it holds even when quality does not rise steadily with effort.